A developer of a PHP homework-feedback tool copies a deploy script to a new machine. The script sets `ANTHROPIC_PROFILE` to a misspelled name. The typo never caused an error before, but after an SDK upgrade the app crashes while creating its Claude API client.

The PHP SDK release for API version `2026-10-21` no longer skips a bad name. When the credential lookup reaches `ANTHROPIC_PROFILE` and it points to a missing or invalid profile, `new Client()` throws `Anthropic\Core\Exceptions\AnthropicException`. Correcting the name or unsetting the variable resolves it.

Before unsetting it, the developer should know what comes next. The lookup tries the workload identity federation variables and then the active profile on disk. The active profile is whichever one the `active_config` file names, and it is `default` otherwise. Earlier versions used no profile when that file was absent, so a `default` profile that was ignored before may now supply the credential.